**Computer use on the Claude API: who does what**

Computer use is the Claude API feature that lets Claude work in a desktop environment by looking at screenshots and operating a mouse and keyboard. It belongs to the client-side tools, so the work is split. Your application supplies the desktop and carries out each action that Claude asks for. Anthropic processes the screenshots and action requests in real time, but it neither hosts the environment nor retains the data.

Since the desktop is yours to provide, so is its isolation. A sandboxed computing environment is required for computer use. A dedicated virtual machine or a container running with minimal privileges are typical choices.

The current way to offer the capability is the computer toolset, a group of member tools such as `screenshot`, `left_click`, `type` and `zoom` that is declared with a single entry in the `tools` array:

```json
{"type": "computer_toolset_20260801"}
```

That entry has no `name` field and states no display dimensions. The toolset is generally available (GA), so the request carries no beta header.

Developers working in Python or TypeScript should begin with the SDK's computer toolset class. The class parses each action that Claude requests and builds the matching result, which is work that would otherwise be written by hand. Note the difference in status: the SDK class is in beta, while the `computer_toolset_20260801` request shape itself is GA.